**How to get a first join working with the Zoom Meeting SDK in React Native**

These steps follow the Meeting SDK React Native preflight runbook in the partner-built Zoom plugin for Claude.

**Verify the path.** Before anything else, make sure the app embeds the meeting through the Meeting SDK for React Native. An app that relies only on a REST `join_url` is not on that path. React Native is one of the wrapper platforms, along with Web and Electron, so plan for extra runtime and bridge checks.

**Pick the interface.** Begin with the default/full UI. A custom UI comes later, once joining and starting meetings is stable.

**Gather credentials.** The runbook lists three groups:

- the Meeting SDK app credentials, which are the Client ID and Secret;
- a Meeting SDK signature/JWT generated by the backend;
- the meeting identifiers, `meetingNumber` and password, along with a ZAK, the credential used for host start flows, when one is needed.

**Follow the lifecycle in order.**

1. Initialize the SDK and register the event handlers.
2. Authenticate the SDK session or token.
3. Join or start the meeting or webinar, using credentials that fit the participant's role.
4. Handle in-meeting events and updates to network and media state.

Event handlers are registered in the first step, ahead of authentication, and the join or start attempt comes only after authentication. A host who starts a meeting in the third step may need the ZAK from the credential list.